**Reviewing a whole branch, and why a pull request review can stop early, in Claude Code**

Comparing an entire branch with the default branch takes no argument on most models since Claude Code 2.1.329 (November 19, 2026), which made that the behavior of `/code-review` with no target. A pull request review that ends without reviewing anything traces to the same release. When `gh pr diff` is refused or fails, two forms of the command stop: `/code-review <pr number> --fix`, and `/code-review` with a pull request URL.